In a stateless protocol, every request can be understood in isolation. The Model Context Protocol (MCP) design accepted for stateless operation keeps one partial exception: a Server-Sent Events (SSE) stream, whether the client or the server initiates it, can carry several requests inside the same stream context. Such a stream never extends past one HTTP request, and implementations use it only if they need it. This is why SEP-2575 (created 2025-06-18, Final) describes MCP as stateless "by default" instead of entirely stateless. For present-day rules, consult the current specification, since the SEP preserves the design as it was accepted.